**What can be set when declaring computer use**

How much can a developer adjust when adding desktop control to a Claude API request? Three things, all optional. Member tools are adjusted one by one through `configs`, a prompt caching breakpoint is placed with `cache_control`, and `allowed_callers` can be stated, although `["direct"]` is the single value it takes here. Leave all three out and what remains in `tools` is the one mandatory parameter, `type`, which identifies the computer use toolset:

```json
{ "type": "computer_toolset_20260801" }
```